**Annotated listing: a compaction request to Claude Opus 5.6, read from top to bottom (Anthropic C# SDK, beta)**

Compaction is a beta context-management feature of the Claude API. The listing turns it on for `claude-opus-5-6`, where `client` is an `AnthropicClient` and `messages` holds the conversation so far.

```csharp
using Anthropic.Models.Beta.Messages;                      // (1)

var betaParams = new MessageCreateParams                   // (2)
{
    Model = "claude-opus-5-6",
    MaxTokens = 16000,
    Betas = ["compact-2026-01-12"],                        // (3)
    ContextManagement = new BetaContextManagementConfig
    {
        Edits = [new BetaCompact20260112Edit()],           // (4)
    },
    Messages = messages,
};
BetaMessage resp = await client.Beta.Messages.Create(betaParams);   // (5)
```

**(1)** Only one Messages namespace is imported, and that is the safest arrangement for beta code. A second line, `using Anthropic.Models.Messages;`, would bring in types that share unprefixed names with the beta namespace. The compiler would then reject those names as ambiguous with error CS0104.

**(2)** The class name looks like a non-beta type, but it comes from the import on line (1). In the Anthropic 13.1.0 package, the request class for the beta endpoint carries no `Beta` prefix.

**(3) and (4)** These two lines belong together. The string `compact-2026-01-12` is the beta flag and sits in `Betas`. The class `BetaCompact20260112Edit` is the edit and sits in the `Edits` list of `ContextManagement`. Both carry the date 2026-01-12, and both are set on the same parameters object.

**(5)** The call goes through `client.Beta.Messages`, the path that accepts the beta namespace's types. An unprefixed `MessageCreateParams` goes in and a prefixed `BetaMessage` comes out, so one statement shows both naming styles.